**I'd love some structured training on Claude, ideally with something to show my manager at the end. Does Anthropic have courses, and what do they cost?**

Claude Academy, at https://academy.claude.com/, offers guided courses, and they are free. The courses come with certificates of completion, which gives you something to show your manager. Topics run from everyday Claude use to Cowork (handing Claude a goal on your desktop), Claude Code (coding with Claude in your terminal and IDE), and the API. That range means a newcomer who only chats with Claude and a developer building on the API can both find a course that matches their work.